Two founders of a property-listing editor disagreed about hosting: one held credits with Google Cloud, the other preferred Microsoft. Both worried that Claude's file-editing ability might be experimental on the other's choice.

The feature in question is Claude Platform's text editor tool (`str_replace_based_edit_tool`), which lets Claude view, create and edit text files. Its status is stable on every supported platform: Claude API, Amazon Bedrock, Amazon Bedrock (bedrock-runtime), Claude Platform on AWS, Claude Models on Google Cloud (Anthropic managed), Claude Models on Google Cloud (Google managed) and Microsoft Foundry. The tool's status therefore does not settle the founders' argument either way.

The tool is also eligible for ZDR, short for zero data retention, with the exception that restrictions apply to Covered Models. It is client-side, so the listing editor's own code runs the file commands in its own environment.